`IZoomVideoSDKShareHelper` is the sharing helper of the Zoom Video SDK for Windows, returned by `getShareHelper()` on the root `IZoomVideoSDK`. The partner-built Zoom plugin in anthropics/knowledge-work-plugins lists its methods for starting and stopping a share, checking share state, locking sharing, enabling multi-share and reaching the whiteboard helper.

```
startShareScreen(monitorId)
startShareView(hwnd)
startShareComputerAudio()
startSharingExternalSource(source)
stopShare()
isOtherSharing() / isSharingOut()
lockShare(lock) / isShareLocked()
enableMultiShare(enable)
getWhiteboardHelper()  → IZoomVideoSDKWhiteboardHelper*
```